**Our compatibility test sends `code_execution_20260120` to each Claude model and marks it "supports programmatic tool calling" if nothing is rejected. Good test?**

No, it will produce a false positive. Accepting the tool version and supporting the feature are separate things. Claude Haiku 4.5 accepts `code_execution_20260120` and later versions of the code execution tool, yet it doesn't support programmatic tool calling, the Claude API feature in which model-written code calls your tools from a container. Your test would mark it as supported anyway. The limitation isn't shared by the whole Haiku line, since claude-haiku-5-5 does support the feature. A better check reads `capabilities.code_execution.supported` for the model from the Models API before any request is sent.